**Effort level when a request specifies none**

The effort level is a request setting, and each model has a default for requests that omit it. Claude Sonnet 5.6 defaults to `medium`. Claude Sonnet 5.5, Claude Sonnet 5 and Claude Sonnet 4.6 defaulted to `high`. Swapping the model ID to `claude-sonnet-5-6` in code that never chose a level therefore lowers the effort, and the request still succeeds with no error. Either set `high` explicitly to remain at the previous level, or try several levels and compare them.